**The `messages` array for multi-turn Message Batches requests**

The `messages` array inside a request's `params` can hold a whole conversation in the Message Batches API. Each earlier turn is listed with the role `user` or `assistant`, and the exchange counts as one batch request. The Claude Cookbook's Python example (October 8, 2024), which submits through the beta-namespace method `client.beta.messages.batches.create`, uses three turns: a user question, an assistant reply and a follow-up user question.

```python
request = {
    "custom_id": "multi-turn",
    "params": {
        "model": "claude-sonnet-5-5",
        "max_tokens": 1024,
        "messages": [
            {"role": "user", "content": "What is DNA?"},
            {
                "role": "assistant",
                "content": "DNA is like a blueprint for living things...",
            },
            {"role": "user", "content": "How is DNA copied?"},
        ],
    },
}
```